**Q: Moving from SDK middleware fallback to the `fallbacks` field. Do my fast mode settings need a second look?**

Yes. Fallback on Claude Platform, where another model takes over a refused request, interacts with fast mode. There are rules for which speed a fallback attempt runs at, and what you set is specified for each way of falling back.

Your migration goes from client-side fallback (the SDK middleware) to server-side fallback (the `fallbacks` request field), so you are changing from one way to another. Check the settings for server-side fallback in Anthropic's "Fallback with fast mode" reference, and confirm there which speed your fallback attempts will use.